**The `fits()` test inside `resized_size()`**

`fits()` is the inner check of `resized_size()`, the reference function for Claude vision that computes the size Claude resizes an image to. It accepts a size only when three conditions hold: the width rounded up to a multiple of 28 is within `max_edge`, the height rounded up the same way is within `max_edge`, and the visual token count (one per 28×28 patch) is at most `max_tokens`. In Python:

```python
def count_image_tokens(width: int, height: int) -> int:
    return math.ceil(width / 28) * math.ceil(height / 28)

def fits(w: int, h: int) -> bool:
    return (
        math.ceil(w / 28) * 28 <= max_edge
        and math.ceil(h / 28) * 28 <= max_edge
        and count_image_tokens(w, h) <= max_tokens
    )
```